**Q: Where did the Compliance API keys page go in the Claude for Government tenant portal?**

Look for **Admin API keys**. In Claude for Government release 2026.12.16.1, the tenant portal's **Compliance API keys** page was renamed **Admin API keys** where tenant usage keys are available. Tenant usage keys, added in beta in that release, let a script read usage and estimated cost across a tenant's organizations through the Analytics API. The rename applied only where those keys are available. Creating keys changed along with the name: administrators began choosing what each new key on that page can read.